**Importing a Claude data export**

A Claude data export can't be imported into another personal Claude account. Anthropic also does not support migrating data between personal accounts. A user who exports chats from one personal account and then creates a second one therefore has a downloaded copy of the data, but cannot load that export into the new account.